After his company moved its computers to a new Claude Desktop setup, an operations analyst found his scheduled tasks and saved skills missing and began rebuilding them by hand.

The managed setting `claudeAiImport.automatic3pImport`, Claude Desktop's automatic import, was extended in v2.31226.0 (2026-10-08) to also bring over:

- Cowork artifacts, projects, memory and global instructions
- scheduled tasks from Cowork and Code
- uploaded plugins, unless `userPluginUploadsEnabled` is off
- saved skills, unless `skillCreationEnabled` is off
- optional plugins that the user had on, from the organization's plugins directory or from a marketplace served from its gateway's or bootstrap server's own address

The wider import also applied to computers that had moved under an earlier release, so the analyst's machine qualifies once it runs v2.31226.0. If his skills still do not arrive, his administrator should check whether `skillCreationEnabled` is off.